**Exact model strings, please. One service goes to the new Mythos, and another gets Claude Fable 5.2 purely as a backup route in place of Opus. The backup can skip the migration work, I assume?**

In Python Messages API code, the swaps are:

```python
model = "claude-mythos-5-1"  # Before
model = "claude-mythos-5-2"  # After
```

```python
model = "claude-opus-5-5"  # Before
model = "claude-fable-5-2"  # After
```

If the service runs Claude Opus 5.6, `claude-opus-5-6` is the ID you replace with `claude-fable-5-2`.

The backup route can't skip the work. The differences between Claude Opus 5.5 and Claude Fable 5.2, including the 30-day data retention requirement, pricing and default effort, apply whether you move main traffic or only a fallback path onto Claude Fable 5.2. For Claude Mythos 5.2, confirm first that your organization has access, since it's limited to verified organizations.